Changing the retry count for a single Claude API call takes one extra method in the chain, and changing it for the whole client takes the same method on the builder. A Rust service could allow five retries on one important request, or switch retries off everywhere by passing zero at build time. The Anthropic Rust SDK, currently in beta, names that method `max_retries()`.

```rust
let message = client.messages().create(params).max_retries(5).await?;
```

```rust
let client = ClientBuilder::from_env().max_retries(0).build()?;
```